**My manager asked whether dropping the thinking budget is a one-way door. What do I tell her?**

Tell her the model decides. Extended thinking is the Claude API setting where `thinking.type` is `"enabled"` and `budget_tokens` fixes a budget. Adaptive thinking replaces that budget with `output_config.effort`.

If your application calls Claude Opus 4.6 or Claude Sonnet 4.6, the move is reversible: restore the budget between turns and accept one prompt cache miss on the following request. Extended thinking is deprecated on both models, but the requests work.

With a Claude 4.7 or later model, there is no way back to a budget on that model. These models reject `"enabled"` and return a 400 error.